**Worked example: reading the Claude CMEK key policy for AWS KMS**

A customer-managed encryption key (CMEK) for Claude Platform or Claude Enterprise uses this AWS KMS key policy:

```json
{
  "Version": "2012-10-17",
  "Statement": [
    {
      "Sid": "AccountRootAdmin",
      "Effect": "Allow",
      "Principal": {
        "AWS": "arn:aws:iam::<AWS_ACCOUNT_ID>:root"
      },
      "Action": "kms:*",
      "Resource": "*"
    },
    {
      "Sid": "AllowAnthropicCMEKCrypto",
      "Effect": "Allow",
      "Principal": {
        "AWS": "arn:aws:iam::915198916910:role/anthropic-cmek-client-us"
      },
      "Action": ["kms:Encrypt", "kms:Decrypt"],
      "Resource": "*",
      "Condition": {
        "StringEquals": {
          "kms:EncryptionContext:anthropic:org_uuid": ["<ORGANIZATION_UUID>"]
        }
      }
    },
    {
      "Sid": "AllowAnthropicCMEKDescribe",
      "Effect": "Allow",
      "Principal": {
        "AWS": "arn:aws:iam::915198916910:role/anthropic-cmek-client-us"
      },
      "Action": "kms:DescribeKey",
      "Resource": "*"
    }
  ]
}
```

All three statements allow actions on `"Resource": "*"`. The first gives the root of the customer's own AWS account every KMS action. The second lets Anthropic's IAM role encrypt and decrypt, provided the encryption context value `anthropic:org_uuid` equals the organization's ID. The third lets that same role describe the key, and it has no condition attached.

Two placeholders need values. `<AWS_ACCOUNT_ID>` takes the AWS account ID. `<ORGANIZATION_UUID>` takes the Anthropic organization ID as a bare UUID, with no `org_` in front. Claude Console users find it at platform.claude.com/settings/organization, and claude.ai users find it under **Organization settings** on the **Organization and access** page. The person building the key in AWS needs this value, so send it to them if the roles are split.

The condition block is mandatory: a policy that omits `kms:EncryptionContext:anthropic:org_uuid` fails verification in Claude. The Anthropic role ARN should match the one Anthropic publishes in its documentation, and an ARN that arrives by email or chat should never be used.